**Getting an MCP server listed publicly**

A developer who wants a deployed MCP server listed publicly has a guide to consult: Anthropic maintains one that covers submission to the public connector directory. The pointer to it appears in `remote-http-scaffold.md`, a reference file of the `build-mcp-server` skill in Anthropic's `mcp-server-dev` plugin, alongside the instructions for users who add a remote server's URL themselves in Claude Code, Claude Desktop or Claude.ai.